A `"file"` image source points the Claude Messages API at an image uploaded earlier through the Files API. In the Anthropic Python SDK, `client.files.upload` takes a tuple of filename, file object opened in `"rb"` mode, and media type; the result's `id` becomes the `file_id`. This source type is not offered on Amazon Bedrock or Claude Models on Google Cloud (Google managed). The example uses `claude-opus-5-6`:

```python
import anthropic

client = anthropic.Anthropic()

with open("vision-example.jpg", "rb") as f:
    file_upload = client.files.upload(file=("vision-example.jpg", f, "image/jpeg"))

message = client.messages.create(
    model="claude-opus-5-6",
    max_tokens=1024,
    messages=[{
        "role": "user",
        "content": [
            {"type": "image", "source": {"type": "file", "file_id": file_upload.id}},
            {"type": "text", "text": "Describe this image."},
        ],
    }],
)
print(message.content)
```